System-prompt instructions take over the job that `temperature` used to do for stylistic variety once an application runs on Claude Sonnet 5. The model returns a 400 error for that parameter, so tone and variety are described in words in the system prompt. Design work has its own recommended technique: ask Claude Sonnet 5 to propose options before building, which produces meaningfully different design directions across runs.